**How to keep Anthropic's text watermark on Claude API output**

Supported Claude models mark the text that they generate as AI-generated by means of Anthropic's text watermark. On some models, the sampling parameters `temperature`, `top_p`, and `top_k` can interfere with it. These steps are for an application that needs its output to carry the watermark.

1. **Identify the model.** The sampling guidance covers six models: Claude Opus 4.6, Claude Sonnet 4.6, Claude Opus 4.5, Claude Sonnet 4.5, Claude Haiku 4.5, and Claude Opus 3, the last of which offers model access on request. The remaining steps apply when the application calls one of them.

2. **Remove the sampling parameters from your own code.** Omit `temperature`, `top_p`, and `top_k` from every request whose output needs the watermark. Removing two and keeping one is not enough. A non-default value for any single one of the three means that the output might not be watermarked.

3. **Review the settings of your framework or client library.** Such a layer might fill in these parameters even when your code never mentions them.

4. **Inspect the request body that is actually sent.** Look for each of the three names in the outgoing request, and remove whichever ones the library has set.

5. **Leave response handling as it is.** The watermark requires no change to the code that reads Claude's responses.